**`external_id` disappeared from my beta user profile objects after a PHP SDK update. Where did it go?**

Version 1.18.0 of the Anthropic PHP SDK (anthropic-sdk-php), released on 2026-12-07, removed three fields from the beta user profiles resource, and each has a replacement:

| Removed | Use instead |
|---|---|
| `trust_grants` (and its type) | `programs` |
| `external_id` | `external_user_details.reference_id` |
| `external_user_onboarded_at` | `external_user_details.onboarded_at` |

For your case, read `reference_id` under `external_user_details`. While you are in that code, search for the other two old names as well, and for any reference to the type that described `trust_grants`, because that type was removed together with the field.